**Telling billing changes from shipping changes**

Edits to an organization's billing or shipping address share one activity type in the Claude Compliance API feed (`GET /v1/compliance/activities`), and separate flags distinguish them. For billing, check `billing_name_updated` and `billing_address_updated`; for shipping, check `shipping_name_updated` and `shipping_address_updated`. Any of these booleans may be null or missing. The record carrying them is the `OrganizationAddressUpdated` object, whose `type` is `organization_address_updated`.